An at sign inside a Claude Haiku 4.5 identifier shows which platform the configuration targets. `claude-haiku-4-5@20251001` is the form for Claude Models on Google Cloud (Google managed). When a hyphen stands in that spot, as in `claude-haiku-4-5-20251001`, the string fits Claude Models on Google Cloud (Anthropic managed). A deployment on Microsoft's side drops the trailing digits altogether, because `claude-haiku-4-5` is the model ID on Microsoft Foundry.